To change the description or org-level role of a service account in the Claude API, send a `POST` request whose URL ends with that account's ID. For an account with the ID `svac_01SDCCSbTxrXDpWc1phhtcfK`, the request line is:

```
POST /v1/organizations/service_accounts/svac_01SDCCSbTxrXDpWc1phhtcfK
```

The last segment fills the string path parameter `service_account_id`. This operation is called Update Service Account, and it authenticates with an `org:admin`-scoped OAuth access token rather than an Admin API key.